**`has_error` (query parameter of List Deployment Runs)**

`has_error` is an optional boolean filter on `GET /v1/deployment_runs`, the beta Managed Agents endpoint of the Claude API. Set to `true`, it returns failed runs, meaning those whose `error` field is non-null. Set to `false`, it returns successful runs, meaning those whose `session_id` field is non-null. Leaving the parameter out returns runs of both kinds.

```
GET /v1/deployment_runs?has_error=false
```